**`mcp.listTools()` and tool conversion in the Kotlin MCP client**

`mcp.listTools()` retrieves the connected server's tools in the Kotlin client from the Model Context Protocol (MCP) "Build an MCP client" tutorial. Each MCP tool is then rebuilt as an Anthropic Java SDK tool through `Tool.builder()` and wrapped by `ToolUnion.ofTool`. The results go into `tools`, a `List<ToolUnion>` that is passed to Claude. When a tool has no description, an empty string takes its place.

```kotlin
val toolsResult = mcp.listTools()
tools = toolsResult.tools.map { tool ->
    ToolUnion.ofTool(
        Tool.builder()
            .name(tool.name)
            .description(tool.description ?: "")
            .inputSchema(
                Tool.InputSchema.builder()
                    .type(JsonValue.from(tool.inputSchema.type))
                    .properties(tool.inputSchema.properties?.toJsonValue() ?: EmptyJsonObject.toJsonValue())
                    .putAdditionalProperty("required", JsonValue.from(tool.inputSchema.required))
                    .build(),
            )
            .build(),
    )
}

private fun JsonObject.toJsonValue(): JsonValue {
    val mapper = ObjectMapper()
    val node = mapper.readTree(this.toString())
    return JsonValue.fromJsonNode(node)
}
```